Oleksandr is the Primary Owner of a large manufacturer's Claude Enterprise plan. His download of the organization's data arrived as several compressed files, he extracted them all into one folder, and the artifact list looks much shorter than he expected.

A large Claude organization data export may split the artifact list across several ZIP files, and the parts may overwrite each other when they are extracted into the same place. That may be what happened to Oleksandr's list. He should unzip each file into its own folder, for example one folder per ZIP, so that every part of the list is preserved. The same advice holds for Primary Owners on Team plans whose export comes in multiple ZIP files.